**Briefing: the skill-creator plugin**

skill-creator is a plugin kept in the `plugins/skill-creator` folder of anthropics/claude-plugins-official, the GitHub repository that holds Anthropic's own plugins for Claude and the `claude-plugins-official` marketplace for Claude Code. The repository describes its `/plugins` directory, where skill-creator sits, as internal plugins developed and maintained by Anthropic. A separate directory, `/external_plugins`, holds third-party plugins added before submissions moved to claude.ai/directory/manage, along with Anthropic's channel plugins (Discord, fakechat, iMessage and Telegram).

The plugin's README states its purpose in one sentence: "Create new skills, improve existing skills, and measure skill performance." Its scope therefore covers building a skill, revising one that already exists, and checking how well one works.

The README then names four situations in which skill-creator should be used. The first is when users want to create a skill from scratch. The second is when they want to update or optimize an existing skill. The third is when they want to run evals, meaning evaluations, to test a skill. The fourth is when they want to benchmark skill performance with variance analysis.

The first situation matches the purpose of creating skills, and the second matches the purpose of improving them. The last two, evals and benchmarking, both concern measurement. The README attaches variance analysis specifically to benchmarking.